**Arguments to `claude --resume`**

`claude --resume` in the Claude Code CLI takes an optional argument that identifies one session, a saved conversation, to resume. The argument has three forms: the session's name, the session's ID, or the absolute path of the `.jsonl` transcript file in which the session is stored.

```bash
claude --resume <name>
claude --resume <session-id>
claude --resume <transcript-path>
```

With no argument, the command opens the session picker instead.